Reviewing a feedback form mockup, an HR coordinator named Felix finds himself writing things like "the third set of choices, under the second heading, on the left." Describing where the problem sits takes longer than describing the fix.

Inline comments in Claude Design solve this. Felix clicks directly on the part of the canvas he means and requests a targeted change, such as "Change this to a dropdown instead of radio buttons" or "Make this button padding larger." Pointing this way is faster than describing the location in chat.

Later, one of his comments seems to have no effect. An intermittent issue can make comments disappear before Claude reads them. The known workaround is to paste the feedback directly into the chat, so Felix does that and names the element he wants changed.